**Two Okta token URLs are floating around our wiki, one with an extra path segment and one without. How do I tell which one gives tokens I can federate to the Claude API?**

Look for an authorization server ID in the path. The endpoint `/oauth2/v1/token`, with no such ID, belongs to the Okta org authorization server. Its tokens are unusable for Claude API Workload Identity Federation: Okta does not publish signing keys for them, so no external party, Anthropic included, can validate them.

The token has to come from an Okta custom authorization server, whose issuer URL looks like `https://<your-domain>.okta.com/oauth2/<auth-server-id>`. Request the token from `/v1/token` under that issuer URL. Building a new server is not mandatory, since Okta's `default` server, at the path `/oauth2/default`, is a custom authorization server and qualifies.